**Quoting path placeholders in my Claude Code hook commands keeps biting me. Any way around the shell?**

Use exec form. Claude Code 2.1.139, released May 11, 2026, added a hook field named `args`, typed as `args: string[]`, which is an array of strings. A hook written with `args` is in exec form, meaning Claude Code spawns the hook's command directly and no shell is involved. Because there is no shell, path placeholders never need quoting. Move your arguments into the `args` array and drop the quotes you had been adding around the placeholders. This requires 2.1.139 or later, which you can confirm with `claude --version`.